People building with AI, specifically software developers, engineers and technical leaders, are the audience Anthropic names for one of its events. Anthropic says attendees will find sessions tailored to their level across a range that runs from those just getting started with Claude to experienced builders. The event designed for this audience is Code with Claude.